**`DiscoverResultResponse`**

`DiscoverResultResponse` is the successful reply a Model Context Protocol (MCP) server gives to a `server/discover` request in specification version 2026-07-28. It is a JSON-RPC envelope with three fields: `jsonrpc`, whose value is `"2.0"`; `id`; and `result`, whose type is `DiscoverResult`, the object describing the server.

```json
{
  "jsonrpc": "2.0",
  "id": "discover-1",
  "result": {
    "resultType": "complete",
    "supportedVersions": ["2026-07-28"],
    "capabilities": { "tools": {}, "resources": {} },
    "_meta": {
      "io.modelcontextprotocol/serverInfo": {
        "name": "ExampleServer",
        "version": "1.0.0"
      }
    },
    "ttlMs": 3600000,
    "cacheScope": "public"
  }
}
```